The fourth fast check of the Slop Test, a reference file in the outreach-composer skill of Anthropic's small-business plugin, asks "Is there a phrase here the owner has never used?" To answer it, Claude compares the outreach draft against the never-uses list in the shared voice profile. The file gives its reason in one line: "One foreign phrase undoes an otherwise good message."